# The ModelInfo object in the Claude Models API

The Claude API publishes its model catalogue through the List Models endpoint, `GET /v1/models`. An application calls it to determine which models are available for use in the API. The list puts more recently released models first.

Each entry in the response's `data` array is a ModelInfo object. Its fields fall into four groups.

**Identity.** `type` is always `"model"`. `id` is the unique model identifier, and `display_name` is a human-readable name. `line` names the model line that the model belongs to: `haiku`, `sonnet`, `opus`, `fable` or `mythos`, and more lines may be added. Claude Opus 4.5 and Claude Opus 4.6 both report `opus`. A model that belongs to no line has `line` set to `null`, and a line should not be inferred from the `id`.

**Timeline.** `created_at` is an RFC 3339 datetime string for the time the model was released. If the release date is unknown, it may hold an epoch value. `deprecated_at` records the model's most recent deprecation in the same format. It is populated for `deprecated` and `retired` models and stays `null` while the model is `active`. The `lifecycle` field holds the current stage, and `retires_at` holds the currently scheduled retirement date or `null`.

**Limits.** Two similar names describe different ceilings. `max_input_tokens` is the model's maximum input context window size, in tokens. `max_tokens` is the largest value that the `max_tokens` parameter can take when using that model. Either one can be `null`.

**Features.** `capabilities` maps capability names to their support details. The whole object may be `null`, so code checks for that before reading inside it.